An agent idea that only fetches information falls short on judgment, since a strong candidate makes the agent weigh evidence and reach a decision. Two other conditions matter alongside that one. The agent's tools must be able to reach existing data, whether it sits in a doc, a database or an API, and a person should be doing the job today, which shows what good output looks like. Meeting all three conditions is the signal to go ahead and build, according to what the Agent SDK workshop (anthropics/agent-sdk-workshop) calls the meta-question.